A session `budget` in Claude Managed Agents (beta) has two fields. The first, `type`, is always `limit`. The second, `max_list_cost`, is an object holding an `amount` and a `currency`. The `amount` is a string of US cents, and `USD` is the only currency currently supported. This Python value describes a $1.25 cap on a session's spending:

```python
budget={
    "type": "limit",
    "max_list_cost": {"amount": "125", "currency": "USD"},
}
```